Tomás built an invoice parser in Java that asks Claude for JSON and then cleans the reply with string hacks whenever the shape drifts. He wants a defined format for the response and needs to know which SDK version and which field to use.

The feature is Structured Outputs. The Anthropic Java SDK first supported it as a beta in 2.11.0, released 2025-11-14. Version 2.12.0, released 2026-01-29, added Structured Outputs support in the Messages API and added `output_config` to the message create params. That same release migrated to sending the message format in `output_config` rather than `output_format`. On 2.12.0, Tomás should think of `output_config` as where the format goes, and treat any example built around `output_format` as reflecting the earlier approach.